Firing off the next turn the moment an ID appears in the stream can backfire on a Claude message thread (beta server-side conversation on the Messages API, header `message-threads-2026-08-12`). The response `id` comes with the `message_start` event, yet continuing from it while the response is still streaming can end in a 404. Record the `id` when it arrives and queue the next messages. The event that clears you to send the continue request with that `id` as `previous_message_id` is `message_stop`.